Per-school rows in a usage report don't add up to the whole at a physics-lab plotting tool, which has Claude run code to chart students' measurements. The developer had filtered out any row without a customer ID.

Those discarded rows hold real usage. When Usage and Cost Analytics API results are grouped by `user_profile_id`, a null value in that field collects two kinds:

- usage metered outside requests, with code execution container time as an example
- usage that named no user profile

A user profile is the record an app keeps for each customer under Linked billing, part of the Claude Platform OAuth beta. Container time won't be found under any school's profile, so keep the null row and label it as unattributed. Billable code execution also can't be billed to a linked customer; the app's maker pays for it.